**Flipping the sort order midway through a transcript**

A developer's review tool shows transcripts of local sessions (run on users' machines) from Claude Platform's Compliance API. When a reviewer toggles the sort direction or opens another session, the tool keeps its current position token, and the next call returns HTTP 400 `invalid_request_error`:

```text
The page parameter is not a valid cursor for this request.
```

On `GET /v1/compliance/apps/sessions/local/{session_id}/messages`, every `page` cursor is tied to the session and the `order` it was issued for. An intact token still fails when it is used with another `session_id` or another sort order.

The tool should store each `next_page` value together with its session and `order`, and send it back unmodified only with that pair. When the reviewer changes either one, the old cursor no longer applies and the tool drops it.